**Briefing: reading the findings on a morning-plant-pulse Operations page**

The Operations page produced by the morning-plant-pulse skill (Claude for Manufacturing plugin) is assembled from `pulse_model.json`, which has twelve keys: `context`, `freshness`, `normalizations`, `today`, `periods`, `downtime`, `data_problems`, `exceptions`, `lockout`, `diagnoses`, `week_over_week` and `checks`. Whatever the engine had to assume is listed in `context` and must surface in the freshness banner or the run notes.

*Diagnoses.* Breakdown-diagnosis records in `safety_flagged` lead the page. Those in `blocked_safety_unknown` make up the first list and are excluded from all figures and rankings. When a record matches a downtime row from the MES (manufacturing execution system) on asset plus start time, the stoppage is counted once.

*Downtime.* Two rankings always appear, `by_asset` and `by_code`, each ranked by minutes and by events, with ranks running 1, 2, 2, 4. Since `by_code` contains no `Other` or blank entry, the number of uncoded events out of all events comes first as a finding in its own right. A stop still in progress adds an event but no minutes.

*Data problems.* The numbered table is the `numbered` list in `data_problems`, and its total is `count`. Items in `checked_nothing_wrong` sit in a block of their own, with no numbers, and are not counted.

*Exceptions.* These cover late jobs, machines down, quality holds and one-sided contradicted items. Where `commitment_impact` is null, the skill instructs Claude to trace it through `sales_order`. If `so_link` is false, the skill's instruction is to state once, with the count: "commitment impact not traceable: no work order to sales order link in the ERP".

*Trend.* The comparison of this week with last is labelled "from this run's exports, not stored history" unless stored records were read.